An upload or a tool-calling response can be held up by your verdict service even when the organization is not in enforcement. Two cases in Inference hooks, a feature for Claude Enterprise organizations only, work this way. With file checks enabled, each checked upload waits until the AI security server replies. With **Validate tool calls** enabled, a response that yields a tool call frame waits as well. Both waits apply in shadow mode and under enforcement.